To have `claude-opus-5-6` advise `claude-sonnet-5-6` in a Go request to the Claude API, the two model names go in different places. The executor, `claude-sonnet-5-6`, is the request's own `Model`, while the advisor sits in a `Model` field on the beta advisor tool entry.

```go
params := anthropic.BetaMessageNewParams{
    Model:     "claude-sonnet-5-6",
    MaxTokens: 4096,
    Tools: []anthropic.BetaToolUnionParam{
        {OfAdvisorTool20260301: &anthropic.BetaAdvisorTool20260301Param{Model: "claude-opus-5-6"}},
    },
    Messages: []anthropic.BetaMessageParam{ /* ... */ },
    Betas:    []anthropic.AnthropicBeta{anthropic.AnthropicBetaAdvisorTool2026_03_01},
}
```

That entry is a `BetaAdvisorTool20260301Param` set on `OfAdvisorTool20260301`.